An internal communications manager asks his team's engineer for a small tool that shows a video channel's permissions and lets him add, change or remove them. The engineer needs the matching Zoom Video Management scopes, the permission strings tied to each API endpoint. The granular OAuth scopes reference in the partner-built Zoom plugin's oauth skill, in anthropics/knowledge-work-plugins, lists four channel permission endpoints:

```
List channel permissions     video_mgmt:read:list_permissions
Create channel permissions   video_mgmt:write:permissions
Update channel permissions   video_mgmt:update:permissions
Delete channel permissions   video_mgmt:delete:permissions
```

Every one also appears with `:admin` on the end, for example `video_mgmt:update:permissions:admin`. The endpoint names mention channels, but the scope strings do not contain the word `channel`, so the engineer copies them exactly rather than guessing something longer. Reading uses `list_permissions`, while the three changing operations use `permissions`.